A real estate agent builds commission forecasts with Claude for Excel on her office desktop. At home she opens the add-in on her laptop, and her earlier chats are missing. Back at the office, she reinstalls the add-in to tidy up, and the old chats are still there.

Both results follow from where the history lives. Claude for Excel stores chat history locally in the browser using IndexedDB, a browser storage mechanism. It is not synced across devices, which explains the empty laptop. Reinstalling the add-in or switching between Claude add-ins does not remove it, which explains the desktop.

To remove the history, she clears it from Settings, which she can do at any time. Clearing removes only the copy in her browser. It does not delete the messages or attached files that Anthropic keeps.